An authorization server connected to Claude Tag through Federated agent access should allow two token types, `oauth-wag+jwt` and `JWT`, since which one it gets varies by organization. Other recipients have a simpler case: a gateway the organization runs, AWS, and Google Cloud are all sent identity tokens marked `JWT`. The field carrying this value in Claude's signed identity token is the `typ` header.